To control mobile access to an organization on a Claude Team or Enterprise plan, open Organization settings, go to Capabilities, and select Claude mobile apps. The path Organization settings > Capabilities > Claude mobile apps was unchanged by the Dec 9, 2026 update that widened what the setting covers. For the setting's current limitations, the Help Center has the list.